**Which endpoint do the advisor data handling terms cover?**

Eligible for zero data retention, restricted for Covered Models, and not eligible for HIPAA: these are the data handling terms Claude Platform states for requests in which an executor model receives guidance from an advisor model through the beta advisor tool. One applicable endpoint is named for these terms, and it is `/v1/messages` when the request uses the `advisor` tool.